# A chronology of web search, web fetch and code execution versions

Three server tools on the Claude API, which run on Anthropic's infrastructure, have several versions each. The version is the `_YYYYMMDD` suffix of the tool's `type` string. Ordered by suffix, they read as follows.

| `type` | What distinguishes it |
| --- | --- |
| `web_search_20250305` | Earliest listed web search version |
| `code_execution_20250522` | Legacy, supports only Python |
| `code_execution_20250825` | Adds Bash and file operations |
| `web_fetch_20250910` | Earliest listed web fetch version |
| `code_execution_20260120` | Adds programmatic tool calling from within the sandbox |
| `web_search_20260209` | Adds dynamic content filtering |
| `web_fetch_20260209` | Adds dynamic content filtering |
| `web_fetch_20260309` | Adds a cache-bypass option |
| `web_search_20260318` | Adds response-inclusion control |
| `web_fetch_20260318` | Adds response-inclusion control |
| `code_execution_20260521` | Discloses the per-cell time limit in the tool description |

Web search therefore has three versions and web fetch has four. The extra fetch version, `web_fetch_20260309`, has no web search counterpart.

The ordering is not a ranking from obsolete to valid. Anthropic issues a new version when a tool's behavior, schema or model support changes, and it leaves older versions available so that existing integrations keep working. The 2026 versions in the table are **capability-keyed**: each adds something, both the new and the old version stay current, and the right one depends on whether you need the addition. Only `code_execution_20250522` is classed as legacy.

Other Anthropic tools relate their versions differently. Some are model-keyed and chosen by target model, some are variants released side by side, and some are successors to earlier beta versions.